Review work lands with the customer's team once a platform's customer holds the bucket for their Claude traffic. The items they review are readable to them and expose a portion of the platform's prompt and instruction text. Enterprise Frontier Safeguards (EFS) calls these items Safety Cases. A platform unwilling to let a customer see such text should be the bucket holder itself.